One query that reaches Google Drive, SharePoint, OneDrive, Slack, Jira and Teams covers more ground than a search of any of them alone. According to the search strategies in Tribe AI's Brand Voice plugin, Notion AI Search does this by federating across its connected sources. For that reason the plugin's discover-brand skill ranks Notion as its primary discovery engine and as the most valuable single endpoint when looking for brand materials.